Four kinds of data in a Claude API organization are expected to be free of individually identifiable health information: support tickets, billing data, the names of workspaces, and user details such as name, email, and phone number. A developer describing a problem in a support ticket is therefore writing in a field where patient details aren't expected. The expectation that these fields hold no protected health information (PHI) comes from Anthropic's Business Associate Agreement (BAA).